**When one search returns near-duplicates**

A shopper types a long, chatty question into Marcus's hobby store assistant, and the five products that come back all look alike. Marcus searches his Pinecone vector database once, using the shopper's sentence as written.

The Claude Cookbook's Pinecone tutorial on retrieval-augmented generation, or RAG (answering questions with retrieved documents), dates from February 18, 2024 and was written in Python for claude-2.1. It runs that single search first and then improves on it. Claude generates 5 very diverse keywords from the question, each keyword is embedded, the index is queried once per keyword, and the results are pooled. The aim is a wide, diverse search that yields more relevant product descriptions.

```python
results_list = []
for keyword in keywords_list:
    query_embed = vo.embed([keyword], model="voyage-2", input_type="query")
    search_results = index.query(vector=query_embed.embeddings, top_k=3, include_metadata=True)
    for search_result in search_results.matches:
        results_list.append(search_result["metadata"]["description"])
```

In this loop, `vo` is the Voyage AI client and `index` is the Pinecone index.